Suppose Claude can use a tool across all of Slack through Claude Tag and only a few channels should keep it. The fix is to remove the Slack-wide assignment and then list the places that remain. On the connector's page, uncheck the credential in the **Access** picker of the **Slack** row under **Assign access**. Next, name each remaining place through **Add place**: select it under **Where**, confirm the entry under **Credential**, and click **Add**. Choosing a workspace includes all of its channels, so pick individual channels for a narrow result. Finish with **Save changes**.